Hana manages a web agency's engineering budget. In several client repositories PR Steward pushes fixes to pull requests, and those repositories are set to review on each push. She sees the review count growing and wonders whether she has to give up per-push reviews to bring it down.

Claude Code Review offers a narrower option. Where PR Steward pushes fixes, an organization can skip Code Review on PR Steward's pushes and so pay for fewer reviews. This matters because spend depends on how many reviews run as well as on what each costs, and the **After every push** value of the **Review runs** setting multiplies cost by the number of pushes. Hana can also cap each repository: an Owner can set separate monthly spend limits for Code Review and for PR Steward.